A rough night of timeouts hit round 4 of tuning a Claude-powered knitting-pattern explainer, and the developer wonders whether those aborted attempts should count against the money she set aside. They produced no scores, after all.

They count. In an eval hill-climb (repeatedly changing a Claude app and rerunning a fixed eval, started with `/claude-api hillclimb`), failed spend is still spend. When she tracks spend against a budget, the cumulative figure has two parts. The first is `sum(cost_usd)` over every `vN/results.jsonl`, the per-case results file in each round's directory. The second is the billed `usage` recorded on failed attempts in each variant's `errors.jsonl` sidecar, the file that logs retries, timeouts and served-model mismatches.

She derives the total from those files whenever she needs it and never keeps it in a maintained counter.